The `cease-desist` skill in Anthropic's claude-for-legal ip-legal plugin names six marketplace reporting programs for infringement takedowns. Amazon Brand Registry handles trademark and copyright takedown and counterfeit removal. Etsy IP Infringement reporting has trademark, copyright and patent forms. eBay VeRO is the Verified Rights Owner program, and Alibaba IPP is the IP Protection Platform. The last two are TikTok Shop IP Protection and Shopify DMCA / trademark reporting.